**`api.wif.tokenFile`: a custom OIDC token for tunnel setup**

`api.wif.tokenFile` is a value in Anthropic's Helm chart for Claude Platform MCP tunnels (research preview) that names the path of an OIDC token for the setup component, the Job that authenticates through Workload Identity Federation and provisions tunnel credentials. By default the chart projects a Kubernetes ServiceAccount token instead. To use another identity provider, such as SPIFFE, Vault or a cloud-SDK sidecar, mount its token with `setup.extraVolumes` and `setup.extraVolumeMounts`, then set `api.wif.tokenFile` to the mount path. The chart copies that path into `ANTHROPIC_IDENTITY_TOKEN_FILE`, and the setup component reads the token there.